**One function for numeric and text tables in a tear sheet**

An ownership or relationships table holds mostly text, while a financial summary or trading comps table holds mostly numbers. The tear-sheet skill in S&P Global's plugin (anthropics/financial-services) covers both with a single function that right-aligns a cell only when its value is numeric. Funding history and M&A activity go through it as well, and M&A activity tables in the investment banking (IB/M&A) template add the option `{ accentHeader: true }`. That function, which Claude is instructed to call for every table, is `createTable(...)`. Its alignment rule reads:

```javascript
const align = colIdx > 0 && isNumeric(cell)
  ? AlignmentType.RIGHT
  : AlignmentType.LEFT;
```